**Checking a profile's keys, buckets and region status**

To see which encryption keys and storage buckets a user profile has for Claude on Google Cloud's Agent Platform, and what status each region is in, a developer sends one read request to the beta Claude API, with the profile's ID in place of `{user_profile_id}`:

```
GET /v1/user_profiles/{user_profile_id}/providers/google/data_controls
```

This endpoint is named "Get Google-Managed Data Controls".